A continuous improvement lead wants to extend her own copy of a manufacturing toolkit so that one step's results feed directly into another. Her plan is to build both steps, then document what passes between them.

The Claude for Manufacturing plugin (GitHub repository anthropics/claude-plugins-official) prescribes the opposite order. A handoff contract is a file defining the shape one skill emits and another consumes. A new one is needed whenever a skill's structured output becomes another skill's declared input, and it should be written before either side. The contracts README gives the reason: "defining a handoff after both sides are built means one of them is wrong." It also keeps contracts separate from either skill, because a contract owned by its producer drifts toward whatever the producer found convenient, and the consumer discovers that in production.